An internal status board for a plant-nursery inventory assistant shows the company's encryption key as a single on/off light. That hides the difference between a stop that can be reversed and a permanent loss.

A key used with Claude's customer-managed encryption keys (CMEK) has four states:

- **Not attached**: the starting state.
- **In use**: Claude reads and writes the data.
- **Unavailable**: requests fail.
- **Deleted**: Anthropic can't recover the data.

Attaching takes the key from Not attached to In use and is one-way. Disabling the key or removing Anthropic's access moves it from In use to Unavailable within 1 hour. Re-enabling it or restoring access returns it to In use. Deleting the key moves it to Deleted from either In use or Unavailable. A board with four labels shows the team that only Unavailable has a path back.